A trailing `*` in the `subject_prefix` of an Anthropic federation rule turns an exact SPIFFE ID comparison into a prefix match. Both forms work because SPIFFE IDs, although URI strings, are handled as opaque text. A value such as `spiffe://prod.example.com/ns/inference/*` is appropriate only when every workload registered beneath that path belongs on the same Anthropic service account; otherwise stay as specific as the workload allows. Patterns more complex than an exact value or prefix call for a Common Expression Language (CEL) `condition` in the Claude API federation rule.